An organization approved for a customer-managed encryption key (CMEK) that also stores its data outside the US gets `400` `cmek_not_ruled_out`, not `503`, when adding to a Bundle through the Claude Tag API (beta, Claude Enterprise only). The earliest matching restriction wins. Restricted compliance configuration ranks first, then using CMEK, then CMEK approved or not ruled out, then non-US data storage, and last, cloud sessions not enabled. To learn which changes are possible, ask the Anthropic account team.